A property-listing app told Claude that a virtual tour was still being built. No reply was stored after that message, and now the tour is ready. The developer is about to stack a second message of results on top of the first.

In Anthropic's Python loop for async tools on the Messages API, new results go in that same last `user` message when no response from Claude has been stored since. They are keyed by `tool_use_id`, and a call's newer result replaces its older one:

```python
last_results = {}  # cleared whenever a response is stored

def add_results(results):
    if last_results:
        messages.pop()
    for result in results:
        last_results[result["tool_use_id"]] = result
    messages.append({"role": "user", "content": list(last_results.values())})
```

Replacing is right when a final result follows a first `"running"` result. A loop that sends progress updates needs different rules, since an update has the same `status` as a first running result.